A 403 seen inside a `limited` cloud sandbox of Claude Managed Agents (beta, header `managed-agents-2026-04-01`) can be either of two different errors. One kind names a blocked host, and it calls for a look at which hosts the environment allows. The other kind carries one of the Claude API's sandbox-restriction messages, such as `The organization that sent this request is not allowed from this sandbox.`, and it means the call has to move out of the sandbox. The message text shows which kind it is.